**What the new duty actually includes**

When a board-game publisher's rules-assistant project grew to eight people, its developer got a new line in his job description: "manage Claude for the team." He knew how to write code that calls the Claude API, but he couldn't say what managing meant or where it ended.

Administering Claude for a company or team comes down to four concerns:

1. Who can use the organization.
2. What each member can do.
3. What the organization spends.
4. What happens to the organization's data.

He builds with the Claude API, so he has a Claude Console organization, and each concern has a counterpart there. Members cover access. Organization roles and workspace roles cover permissions. The Usage and Cost pages show spending. Data residency and data retention cover data. Writing code that calls Claude is a separate subject from these four.